A quality engineer learns that a customer has reissued a drawing. He has to find out which issue the shop's estimate was read from, and is puzzled that some other estimates leave that field empty.

The answer is in `drawing_revision_priced_to`, a required header field of the geometry estimate in the claude-for-manufacturing plugin. It names the drawing revision that every feature in the estimate was read from.

Its type is string or null, and it is null only where there is no drawing. That happens on two geometry paths. On path A the customer sent text specifications, and the estimate then supports a ROM (a rough estimate) only, never a firm quote. On path C1 the customer sent a STEP or other 3D file, and each feature's `source_ref` names the STEP file. Any estimate read from a drawing has to carry the revision.